Dainius Kavoliunas, who led Hostinger's Horizons project as Head of Product, said the implementation of Claude in the AI website builder proved remarkably straightforward. "Integrating Claude family models was a breeze," he said in Anthropic's case study of Hostinger. He credited the documentation for the quick start, adding: "The API documentation made it simple, clear and fast to get started."